**Usage balance and spend limit for Claude Tag**

The organization's usage balance pays for channel work and group DM work done by Claude Tag, which is Claude working in Slack on Team and Enterprise plans. A spend limit caps how much of that balance Claude Tag can draw each month. One-to-one direct messages from a person who has connected a Claude account are the exception: they bill to that user's own seat, like the rest of their claude.ai usage.